**My newest stored activity is `lapsed`, yet the Security posture endpoint still returns an attestation. Is that wrong?**

It depends on the value the lapsed activity carries. With `accepted_risk`, the Compliance API's daily comparison calls it a Match in two cases: `attestation` is `null`, or it shows the earlier activity's time with `state` `check_passing` or `setting_changed`. With `completed` or `control_failed`, only a `null` `attestation` matches.

The related cases work similarly. When the newest Activity Feed activity for the control is `cleared`, or you have stored none, a `null` `attestation` is a Match. The exception is an entry whose `status` is `failed` while `current_value` is `null`; that points to an attestation as Failed missing from your store and is a Look into.